Turo is a plugin listed in the Claude marketplace on claude.com, where its short description reads "Search Turo car rentals." Once added to Claude, it lets a user search Turo's inventory from within Claude. The cars in that inventory are offered by Turo's hosts, whom the listing describes as "a vibrant community of trusted hosts."